`CostBasisStrategy` is the TRES Finance GraphQL enum that names a costing method for cost basis calculation. The tres-cost-basis skill in the TRES Finance plugin for Claude Code lists six values for it:

```
FIFO
FIFO_IMPAIRMENT
LIFO
AVG
MAX_GAINS
MAX_LOSSES
```

The `defaultStrategy` argument of the `updateCostBasisStrategyByDate` mutation is typed `CostBasisStrategy!`, so it takes one of these values.